Ask the greenhouse assistant how damp bed six is, and it goes quiet. Logs show that the agent requested the grower's own soil-moisture tool and that the backend read the sensor successfully, yet the session remains idle with `stop_reason: requires_action`. The reading was never handed back.

In Claude Managed Agents, the application supplies the result of a custom tool call by sending a `user.custom_tool_result` event. The backend posts it to `POST /v1/sessions/{id}/events`, or in the Python SDK includes it in the `events` list of `client.beta.sessions.events.send`. That is the event the session is blocked on.

Two neighboring types do other jobs. `user.message` carries what the grower says, and `user.tool_confirmation` approves or denies a call that paused for approval. The moisture reading belongs in `user.custom_tool_result`.